**Subagent system prompts and prompt engineering**

A subagent's system prompt, the instructions given to a specialized agent that handles one subtask, needs the same care as a single agent's prompt. Anthropic's article "Building multi-agent systems: When and how to use them" (January 23, 2026) notes that each specialized agent is only as good as its instructions. The prompt engineering best practices that improve a single agent's outputs therefore apply to the system prompt of every subagent in the system.